Tomás, a procurement coordinator, has been told that Claude can check supplier paperwork for his team, but he can't tell where to start or where the results would show up.

With Claude Tag, a document review starts as an ordinary Slack message. Tomás pastes a request mentioning `@Claude` into the channel where the review belongs, such as his procurement channel:

```text
@Claude review the supplier proposal against the review checklist, and post one finding per item.
```

Claude then reads both the document and the criteria from the tool connected to that channel, for example Google Drive. Progress updates appear in the thread under his message while the work runs, and the findings arrive in the same thread. Tomás and his colleagues can follow the whole review in one place.